# Review: an outdated Claude Code onboarding sheet

A team submitted this cheat sheet for review against Claude Code 2.1.83, released March 25, 2026.

```text
1. Stop all background agents with Ctrl+F.
2. Fetch background task results with the TaskOutput tool.
3. MEMORY.md is only cut off at 200 lines.
4. All teams must edit the single managed-settings.json.
5. The claude-cli:// handler cannot be prevented from registering.
```

**Line 1: change it.** The binding moved to `Ctrl+X Ctrl+K` in 2.1.83, because `Ctrl+F` shadowed readline's forward-char. Mention that `chat:killAgents` and `chat:fastMode` became rebindable through `~/.claude/keybindings.json`. The sheet could also list `Ctrl+X Ctrl+E`, a new alias for the external editor that worked alongside `Ctrl+G`.

**Line 2: change it.** `TaskOutput` was deprecated in this version. The replacement was the `Read` tool, pointed at the output file path of the background task.

**Line 3: incomplete.** The memory index gained a size limit. It truncated at 25KB as well as at 200 lines, so a file with few but long lines could still be cut.

**Line 4: no longer required.** The release added `managed-settings.d/` beside `managed-settings.json`. Separate teams could deploy independent policy fragments there, and the fragments merged in alphabetical order.

**Line 5: wrong.** The `disableDeepLinkRegistration` setting prevented registration of the `claude-cli://` protocol handler. Linux readers should also be told that registration began to respect `XDG_DATA_HOME`.

**Verdict.** Changes requested on all five lines. Add the version number to the sheet's heading, and tell readers to compare it with the output of `claude --version`.